When an OpenTelemetry backend receives nothing from Claude Code, two log prefixes need to be told apart. The `[Anthropic telemetry]` prefix marks Anthropic's own operational telemetry, so those lines are not a sign that your configuration is broken. The errors that matter are tagged `[3P telemetry]` (3P means third-party), which is how Claude Code reports failures in exporters you set up. To get this log, launch Claude Code with the `--debug-file` flag and read the file at that path.

```bash
claude --debug-file <path>
```